**Q: I'm setting up the Claude Office add-in with the claude-for-msft-365-install plugin, and I keep running into steps about registering my own app in Azure. Doesn't Anthropic already have one? Why would I need another?**

A: Anthropic does have a default multi-tenant app, but several add-in manifest configurations need an Entra (Azure AD) app registration in your own tenant instead. There are two possible reasons. One is that the token's `aud` claim, which names the resource the token is meant for, must match a resource you control. The other is that your tenant is in a sovereign cloud, where Anthropic's app does not exist. The plugin, published in the GitHub repository anthropics/financial-services, gives one set of registration steps for all of these configurations.